**My pipeline set the Bundle's repos at 9:00, an admin edited them in claude.ai at 9:30. What's live now?**

The admin's edit is live, because the later change wins. The repository lists of a Claude Tag Bundle, which gives Claude GitHub access from Slack, can't be locked against edits in claude.ai, so an update through the Claude Tag API (beta, Claude Enterprise organizations only) gets no lasting priority. The rule also works in reverse: your pipeline's next update replaces each list it sends, and it removes any repository left out, including one the admin added. Check the current state with the Python SDK:

```python
client = anthropic.Anthropic()

result = client.beta.organization.claude_tag.bundles.repositories.retrieve(
    "capp_011CZkZjLP1cWxj5EtMmdgbq"
)

for repository in result.repositories:
    print(repository)
```